A company's expense tool decides whose reports an agent may open by reading an employee ID that arrives with the agent's requests. The ID originates in session metadata. Dozens of contractors can build agents on the same server, and access decisions run through an authorization service that the company wrote itself.

Upgrading self-hosted Claude Managed Agents to 0.20.0 affects both pieces. A caller with the `developer` role can set session metadata to pose as someone else. Wherever a service trusts that metadata in headers or agent tokens, the `developer` role should be held only by trusted people, so the contractor list needs review.

The custom authorization service needs attention too. Update its rules and the server settings as part of the move from 0.18.0. Without those updates, the server doesn't start, or the rules allow more than the company intends.